**Q: Before shipping a risky change, I want to know what else it could break and which teams to loop in. What in the Rootly plugin for Claude handles that?**

That work belongs to `deploy-guardian`, which the Rootly plugin's marketplace listing describes as a deployment safety specialist. It is meant for three tasks. The first is blast-radius analysis, or working out how far a deployment's effects could reach. The second is downstream dependency checks, which look at what depends on the thing being changed. The third is cross-team coordination planning, which addresses your question about involving other teams. Deploy safety is one of the plugin's four areas, alongside incident response, on-call management and retrospectives.